# Worked example: one model for an agent on AWS and Azure-hosted Foundry

A team runs a log-analysis agent in two places, Claude Platform on AWS and Microsoft Foundry (hosted on Azure). It wants a single model in both, with a task budget: an advisory token allowance for the full agentic loop. The feature is in beta on select models and needs the `task-budgets-2026-03-13` beta header.

**Step 1: confirm the platforms.** The Messages API offers task budgets in beta on the Claude API, Claude Platform on AWS, both forms of Claude Models on Google Cloud (Anthropic managed and Google managed), and both forms of Microsoft Foundry (hosted on Anthropic and hosted on Azure). Both targets qualify, but each platform has its own model list.

**Step 2: write out the AWS list.** It has eleven entries: Claude Fable 5.2, Fable 5.1 and Fable 5; Claude Opus 5.6, Opus 5.5, Opus 5, Opus 4.8 and Opus 4.7; Claude Sonnet 5.6 and Sonnet 5.5; and Claude Haiku 5.5. No Claude Mythos model appears.

**Step 3: write out the Azure-hosted list.** It has six: Claude Opus 5.5, Opus 5, Opus 4.8, Sonnet 5.6, Sonnet 5.5 and Haiku 5.5.

**Step 4: intersect.** All six Azure-hosted models are also listed for AWS, so those six are the candidates. The team's first choice, Claude Opus 5.6, drops out because Foundry hosted on Azure does not list it. Claude Opus 4.7 and the Fable and Mythos models are missing from that list as well.

**Result.** The team selects Claude Opus 5.5, which supports task budgets on both platforms.